# Choosing how Claude Desktop authenticates to a bootstrap server

A bootstrap server is an HTTPS endpoint that your organization hosts and that returns configuration to Claude Desktop as JSON. When the app asks for that configuration, it presents one of two things: the bearer token of the signed-in user, or request headers that an administrator configured. Three modes build on this, and you select one by the keys you set alongside `bootstrapUrl`.

**Do your users already sign in through an OIDC provider?** Choose the separate identity provider mode, which uses PKCE. It suits Microsoft Entra ID, Okta, Ping, or any other provider that doesn't require a client secret. Claude Desktop opens the system browser and runs an OAuth authorization-code grant with PKCE. Set `bootstrapUrl` and `bootstrapOidc`.

**Can your server issue tokens itself?** Choose the device-code mode, in which the bootstrap server, or the gateway it fronts, is the authorization server. It has to implement RFC 8414 discovery and the RFC 8628 device-code grant. The only MDM key is `bootstrapUrl`. When the configuration endpoint and inference share an origin, a single sign-in serves both.

**Is the device or a service account the identity you want to check?** Choose the request-headers mode. The header can be a static `Authorization: Basic …` value, an API-key header, or a short-lived token that a script on the device retrieves from your secrets manager. Set `bootstrapUrl` with `bootstrapHeaders`, `bootstrapHeadersHelper`, or both. Nobody goes through a browser step, and there is no per-user sign-in. The trade-off is that the response can't differ by signed-in user unless your headers identify one.

Plan for one more request. If no headers are configured and the user still needs to sign in, Claude Desktop's first request arrives without a bearer token. Your server should reply to it with `401`.